Not all of JSON Schema is available to a Claude API tool that has its inputs enforced. A developer moving an existing schema into such a tool keeps the standard format and has to stay within the supported subset, so checking the schema against the JSON Schema limitations is part of the job. The field in question is the tool's `input_schema`, and the limits accompany strict tool use, the feature enabled by `strict: true`.